An elementary teacher who teaches every subject is used to seeing which earlier skills sit beneath a math standard. She expects the same kind of map when she asks Claude to tier a lesson on local government.

The social studies reference in Anthropic's `k12-lesson-differentiation` skill explains why she will see something different. It says that, unlike for math, the Learning Commons Knowledge Graph does not provide explicit prerequisite mappings for social studies standards. The skill therefore relies on two prerequisites that apply to nearly every social studies lesson and treats them as stable defaults. One is content vocabulary, the specific terms needed to access the lesson's sources and tasks. The other is sourcing as a taught routine: asking who produced a source, why, and under what conditions. Rule R3 grounds below-level scaffolds in these two.